A 2x reduction in AI code churn is one of the headline results in Anthropic's case study on Zencoder, the software engineering agent company founded by Andrew Filev. The case study ties the lower churn to accuracy: code produced with Claude needed less rework afterward. The figure is relative, comparing the Claude-based setup with the best solution Zencoder had before it, not with any other vendor's product.